During a bug investigation, a QA analyst at a travel booking company has the ID of one stored entry written in a ticket and wants to fetch only that entry, not the whole collection. The Memories (Amazon Bedrock) beta API on the Claude platform has an operation for this, Retrieve a Memory, sent as a GET request:

```
GET /anthropic/v1/memory_stores/{memory_store_id}/memories/{memory_id}
```

Two values go into the path. The first, `{memory_store_id}`, identifies the memory store, and the second, `{memory_id}`, identifies the single memory within it. The analyst therefore needs the store's ID as well as the one from the ticket. If she left off the final `/{memory_id}` segment, her GET request would match List Memories, a separate operation that lists the memories in the store.